**If I hit Stop in the Claude Code VS Code extension, everything Claude is doing halts, right?**

Not necessarily. Clicking **Stop** ends the response, but any work that Claude started in the background can keep running afterward, so don't treat the button as a guarantee that all activity has ceased. As for finding it: **Stop** isn't a separate control. The send arrow in the prompt box turns into the **Stop** button under two conditions together, which are that Claude is working and that the prompt box is empty. If you have already typed something in the box, the second condition isn't met.